**Q: I hit a 422 `multi_file_unavailable`, and a colleague hit `file_set_unavailable`. They sound alike. Does adding the zip option fix both?**

No. On the Compliance API's Download Code Artifact Content endpoint (`GET /v1/compliance/apps/code/artifacts/{artifact_id}/content`), the two codes describe different situations.

`422` with `multi_file_unavailable` appears when the Artifact is a Claude Doc or a Claude Sheet and the request does not set `multi_file_format=zip`, or when the latest version cannot be returned as a single file. Add the parameter when the error's message says to.

`422` with `file_set_unavailable` appears when the request already sets `multi_file_format=zip`, the Artifact is neither a Claude Doc nor a Claude Sheet, and one of the latest version's files has a path that the API cannot export. Do not retry that one.